A knitting-pattern app is migrating its assistant's notes from an old database, where each note has years of edit history. The developer hopes to write those old revisions straight into the new system's history records.

Claude Managed Agents (beta) keeps such notes as memories in a memory store, and memory versions are a separate nested resource. Versions cannot be created or updated directly, so that import path is closed:

```
client.beta.memory_stores.memories         create retrieve update list delete
client.beta.memory_stores.memory_versions  list retrieve redact
```

The Python migration script writes through the memories resource, using `create` for each note and `update` for later changes. It touches versions only with `list`, `retrieve` or `redact`; they have no `delete` or `archive` either. In Go the resource is `client.Beta.MemoryStores.MemoryVersions`, with `List`, `Get` and `Redact`. The SDK sets the `agent-memory-2026-07-22` beta header on memory store calls.